Sharing one request builder between live calls and bulk jobs seemed tidy to a Java developer at a construction-bidding startup. The builder puts a server-side time limit on every proposal request, and he now wants to submit those requests through the Claude Message Batches API.

With Resumable Messages (beta, header `resumption-2026-10-08`), a batch request can't set `server_timeout_minutes`. The name is `serverTimeoutMinutes` in Java and PHP, and `ServerTimeoutMinutes` in C# and Go. His builder has to omit the field for batch `params`.

The default server timeout isn't a dependable stopping point in a batch either, because a request that reaches it might keep running instead of stopping. Should the request pause, it needs no special path. He finds `resumption` with `type` `available` in the result's stop details (`stopDetails` in Java), takes the `token`, and sends it back in a new batch, as with any other pause.